This week a 1L has an opinion to read for Contracts, a practice essay she wants feedback on, and an outline that stops at week three. The capability list that the law-student plugin from Anthropic's claude-for-legal repository shows after its cold-start interview has a skill for each. `/law-student:case-brief` briefs a case in her own format: "Opinion in, brief out — in the format you actually use for class." `/law-student:irac-practice` grades an IRAC essay on structure, issue-spotting, rules, analysis and organization, and it does not rewrite the essay. `/law-student:outline-builder` builds or extends a class outline in her format and subject, iteratively as she goes. The plugin's README describes every output as a study scaffold, not a model answer, so the thinking and writing remain hers.